Stage managers at a regional theatre tap buttons like "scene two moved to Thursday," and a Python backend forwards each change to a running Claude Managed Agents session on the Claude API. The developer keeps a spreadsheet-style log of what was sent and when, and it drifts out of step with his other monitoring.

The Anthropic SDK can record these sends with OpenTelemetry. It traces the requests that your code sends, and events sent to a Managed Agents session are among them. Each request gets a span, a record of one operation, nested in the application's own traces.

```bash
pip install --upgrade anthropic
pip install opentelemetry-sdk
```

The second command is needed only if the application doesn't use the OpenTelemetry SDK yet. He registers a tracer provider before the first call and checks that `ANTHROPIC_OPEN_TELEMETRY` isn't `false`. The agent's work inside the session belongs to API tracing instead.